The Code with Claude session "Designing multi-agent systems: when to split, when to sandbox, what to ship" describes a multi-agent architecture, meaning a system in which several agents share the work. Its description lists three elements. Context windows are kept clean, agents are sandboxed and have unix tools, and the agents responsible for understanding are separate from the agents responsible for writing. The architecture belongs to a product in which Claude generates branded documentation sites from a GitHub repo or URL.